**A passing test that covers only part of the failure**

Your handler for mismatched Claude API structured output can pass a forced test and still never have seen truncated JSON or a strict tool call. The forced test relies on a schema that nothing satisfies, because every object must nest one more:

```json
{"type": "object", "properties": {"next": {"$ref": "#"}}, "required": ["next"], "additionalProperties": false}
```

Its response holds thinking or nothing at all in `content`, in streamed and non-streamed requests alike. The call costs the same way any other request does. What it confirms is that your code recognizes `schema_enforcement_failed`, returned by models later than Claude 5.5. The recursive schema is suitable for this test only.